Seasonal hires at a ski resort get their Claude accounts through the company directory, and the IT lead wants a page listing the changes that the directory pushed. Those events have no person's email to show, so the page's "source" column needs something else.

The Compliance API Activity Feed gives them their own actor type, `scim_directory_sync_actor`. It appears when an identity provider, such as Okta, Microsoft Entra ID or JumpCloud, pushes a change through SCIM directory sync. Select activities whose `actor.type` has that value, then read its three key fields: `workos_event_id`, `directory_id` and `idp_connection_type`.

For the column, `idp_connection_type` works as a label, with values such as `OktaSCIMV2` or `AzureSCIMV2`. The field is nullable, so the page should show `directory_id` or a placeholder when it is `null`.